The `computer_20250124` and `computer_20251124` tool versions, which came before Claude's computer use toolset, carry two kinds of overhead. They add 466–499 tokens to the system prompt, and each tool definition takes about 735 input tokens, a figure measured with `computer_20250124`. Neither number describes `computer_toolset_20260801`, whose default members add about 4,500 input tokens as one combined amount.